**Q: I assume a developer's "acceptance rate" in Claude Code telemetry is just accepted edits over all edit decisions. Is that how it's calculated?**

That matches the Claude Code ROI guide in Anthropic's claude-code-monitoring-guide repository. The metric involved is `claude_code.code_edit_tool.decision`, which records code editing tool permission decisions, so it shows how often developers accept or reject suggested changes. The guide's pseudocode sums the decisions marked as accepted and divides by the count of all decisions, with both grouped per developer:

```
acceptanceRates = sum(claude_code.code_edit_tool.decision{decision="accept"}) by (developerId) / 
                 count(claude_code.code_edit_tool.decision) by (developerId)
```

Here `developerId` is the telemetry attribute `user.account_uuid`, as the guide defines it in its per-developer ROI example. The result is one tool acceptance rate for each developer.